**Experienced Java dev here. With a raw schema in the Claude Java SDK, I have no class to map the structured outputs result onto. What's a clean way to read it?**

Pull the string out of the first text block and parse it into a Jackson tree. Structured outputs make Claude's response follow your JSON schema, and the JSON comes back in a text content block. Stream `content()`, flat-map each block's `text()`, take the first result, and call `.text()` on it. `new ObjectMapper().readTree(json)` then produces a `JsonNode`, so no dedicated class is needed.

Here, `client` is your `AnthropicClient`, and `createParams` is the `MessageCreateParams` that carries the schema in its `OutputConfig`:

```java
import com.fasterxml.jackson.databind.JsonNode;
import com.fasterxml.jackson.databind.ObjectMapper;

String json = client.messages().create(createParams).content().stream()
    .flatMap(contentBlock -> contentBlock.text().stream())
    .findFirst()
    .orElseThrow()
    .text();

JsonNode contact = new ObjectMapper().readTree(json);
IO.println(contact);
```